Two similar-looking commands appear in the setup notes of a library-cataloging startup, and a new hire cannot tell which belongs on the server and which belongs inside the container that describes a batch of donated books.

In the spawn-script setup for self-hosted Claude Managed Agents (beta), the two `ant` CLI commands do different jobs in different places. The host runs the poller, which claims work and calls the launch script for each work item:

```bash
ant beta:worker poll --on-work ./spawn.sh
```

The sandbox image runs the worker as its entrypoint:

```dockerfile
ENTRYPOINT ["ant", "beta:worker", "run"]
```

When a sandbox starts, `ant beta:worker run` takes its session details from environment variables, handles that single session, and exits. Claiming stays on the host, and every container lives for one session's work.